**Editing the setup versus editing a queued task**

A bike-repair scheduling tool has two code paths with "update" in their names. One changes the settings of the place where its agent runs, and the other changes a single queued task. The developer's access spreadsheet lists the same permission beside both, because the URLs start alike.

On Claude Models on Google Cloud (Anthropic managed), Google Cloud IAM treats these as different operations. `environments.update` authorizes exactly one route, the one that changes the environment:

```
POST /v1/environments/{environment_id}
```

Changing a work item, meaning one entry in the environment's work queue, falls under `environments.processWork`:

```
POST /v1/environments/{environment_id}/work/{work_id}
```

The two permissions are separate, so the spreadsheet's second row should read `environments.processWork`. The role choice stays the same either way: `roles/claude.user` and `roles/claude.admin` include both permissions, and `roles/claude.viewer` includes neither.